The Design stage in Anthropic's article "The path to an AI-native SDLC" has a Crawl level, where people prompt, and a Walk level, where people approve. At Crawl, an engineer works with Claude to produce a design doc, and the security, compliance and privacy impact assessments remain separate. At Walk, the accepted `intent.md`, the file that states what to build, triggers Claude to write a single `spec.md` that covers both requirements and design. While writing it, Claude applies policies maintained by the security, compliance and privacy teams.